**How to approach a full disk with MSApps Mac Agent Hygiene**

These steps use MSApps Mac Agent Hygiene, the Claude marketplace plugin for Macs that run Claude Code agents.

1. **Take a snapshot.** Run the plugin's slash command:

```
/hygiene-status
```

It returns a disk hygiene snapshot for this Mac covering four things: free space, caches, stale worktrees and the state of the LaunchAgent, the plugin's daily scheduled macOS job.

2. **Ask for help in plain words.** The plugin's mac-agent-hygiene skill is meant to be used when the user makes requests like these:
   - "clean up the Mac"
   - "the disk is full"
   - "free disk space"
   - "why is my Mac full"
   - "stale worktrees"
   - "remove old worktrees"
   - "install the hygiene agent"

3. **Read the plan.** The plugin follows the rule "Plan first, apply on confirm", so a plan comes before any change. For caches, the candidates are regenerable ones, which can be rebuilt later: Xcode DerivedData, leftover plugin clones and browser-profile caches.

4. **Confirm.** Once the plan is confirmed, the plugin applies it.